Starting a slide deck or design from inside a chat, task, or project page that is already open takes Claude Desktop 7.37095.0 or newer in Claude for Government. (A project's page opens from its card under **Projects**.) From the home screen's message box, the Design and Slides beta minimum of 6.6395.0 is enough. In each place, the user types `/slides` for a deck or `/design` for a design, adds a description, and sends it:

```
/slides a deck introducing our new project
```

A command appears only if administrators have enabled that type.